One team's AI success can prompt another team's ideas. A drug safety group that demonstrates adverse-event pattern detection may lead regulatory affairs to picture quicker submission preparation, and a research group's results with literature synthesis may get clinical teams thinking about documentation uses. Since pilot momentum by itself will not scale adoption, pilots should be built to expose possibilities outside their immediate scope. Anthropic calls this effect cross-pollination in its Enterprise AI Transformation Guide for Life Sciences.